# A validation error after reusing a request that has fallback configured

Copying a Messages API request into a Claude batch can fail validation if the original was set up for server-side fallback. Fallback on the server doesn't apply to batches, so its parameter is among the few that batch requests cannot include. The fix is to drop `fallbacks` from the request before sending it to the Message Batches API.